**Our plant doesn't have a quality document library yet. What will the Claude for Manufacturing NCR skill say about repeat defects when there's nothing to look through?**

The `ncr-writeup` skill in Anthropic's Claude for Manufacturing plugin tells Claude to say "no searchable history available." That applies when there is no quality document library, or when the library holds nothing for the part. The value is `no_searchable_history`, kept separate on purpose from `first_occurrence`, which means a search was run and nothing was found. The skill forbids saying nothing. Following the plugin's shared `absent-is-not-zero.md` file, it reasons that silence reads as "no recurrence," which is a far stronger claim than the evidence supports and exactly the wrong thing to tell a quality manager.